An administrator who wants to edit a Claude Enterprise custom role, or change which groups it is attached to, cannot do so with an Admin API request. The API can report the roles, their permissions and the roles attached to each group, and its access to them ends at reading. The place to make such changes is claude.ai organization settings (https://claude.ai/admin-settings).